A pet adoption platform generates one-line captions for animal photos from shelter notes, and its developer wants no reasoning step at all. Adding "answer immediately" to the prompt was the first attempt, but that is only steering.

Claude Sonnet 5 has adaptive thinking on by default, so leaving out the `thinking` field does not stop it. To turn thinking off entirely, the Claude API request must include:

```text
thinking: {type: "disabled"}
```

There is an alternative worth testing first. The platform previously ran Claude Sonnet 4.6 with thinking off, and for teams in that position the recommendation is to try Claude Sonnet 5 with thinking on at a lower effort level. Effort is the parameter that trades capability for speed and cost, and `medium` and `low` sit below the default of `high`. With thinking on, `max_tokens` must cover thinking plus the caption.